**Q: Finance asked me whether it was our billing address or our shipping address that got edited. Can the Compliance API tell the two apart?**

It can. `GET /v1/compliance/activities` records these edits under the activity type `organization_address_updated`, which means the organization's billing or shipping address was updated. Four flags show which parts changed:

- `billing_address_updated`
- `billing_name_updated`
- `shipping_address_updated`
- `shipping_name_updated`

To list only these events, filter by type:

```
GET /v1/compliance/activities?activity_types[]=organization_address_updated
```

Every flag is an optional boolean that may also be null, so handle missing and null values as well as `true` and `false`. Names have their own flags, which lets you distinguish a billing name change from a billing address change.